Law, market practice and a given team's appetite for risk differ too widely for one hardcoded set of NDA positions to be safe. That is the rationale Anthropic's claude-for-legal commercial-legal plugin gives for leaving built-in positions on non-disclosure agreement terms out of its triage skill, `nda-review`. The skill carries none of its own and relies on the `NDA triage positions` that each team records in its playbook.